The lists of cloud sessions and other-machine sessions that Claude Code reads for cross-session messaging are bounded. Claude Code goes through them newest first and stops after a limited number of pages. An older session that fell past those pages is missing from the results, and Claude can't send it a message by name.